# Glossary: terms for consistent output on the Claude API

**Format specification.** A precise description, written into the prompt, of the shape that a response must take. It may use JSON, XML or a custom template of the developer's own design. The purpose of being exact is that Claude then follows each formatting element the developer requires.

**Preamble.** The friendly introductory text that Claude may write ahead of the requested content.

**Prefill.** Text that the developer places at the start of the `Assistant` turn, usually the first characters of the wanted format. On Claude models that accept a prefill, it bypasses the preamble and holds the reply to the developer's structure. Claude 4.6 and later models do not support prefilling, and neither does Claude Mythos Preview.

**Constraining with examples.** Showing Claude a sample of the desired output inside the prompt. This is more effective than abstract instructions.

**Grounding in retrieval.** Basing Claude's answers on retrieved material.

**Consistency techniques.** The group name for four prompting methods defined above: format specification, prefill (on models that support it), constraining with examples and grounding in retrieval. Each one is a way to make Claude's responses more consistent.

**Structured outputs.** A Claude Platform feature, available on models that support it, for JSON that follows a schema. When a response has to conform to a schema, this feature is the recommended tool, ahead of the prompting methods. The prompting methods take over when a developer needs more flexibility than a schema allows.